**Q: If I strip away all the tooling, what's the minimum that counts as an eval for an app built on Claude?**

Three things have to exist. The first is a set of input examples, meaning the cases you feed to the app. The second is a way to run the app against each of those inputs. The third is a way to grade each output that comes back.

Take a Claude app that drafts replies to customer emails. The inputs are a collection of emails, the runner passes each one through the app, and the grading method judges each drafted reply. A pile of emails with no grading is only one of the three parts. The `claude-api` skill's `/claude-api build-eval` command uses this same three-part definition when it builds an eval with you.